Building a list of sales leads, looking into a company and tailoring an outreach message all draw on business-to-business (B2B) data. The Claude marketplace lists a plugin that supplies such data inside a Claude chat so that users can do those three jobs there. That plugin is called Vibe Prospecting.